# Comparison: where to start effort on four Claude Opus models

The effort parameter (`output_config.effort` in the Claude Messages API) trades capability against tokens spent. Its advice has shifted between Opus models, so check which one your code names.

| Model | API default | Start at |
| --- | --- | --- |
| Claude Opus 4.7 | `high` | `xhigh` for coding and agentic use |
| Claude Opus 4.8 | `high` | `xhigh` for coding and agentic use |
| Claude Opus 5 | `high` | `high` |
| Claude Opus 5.5 | `medium` | `medium` |

**Claude Opus 4.7 and Claude Opus 4.8.** The starting point for coding sits above the default, so you have to pass `xhigh` yourself, and your value overrides the default. On Claude Opus 4.7, `high` is the floor for most intelligence-sensitive workloads, `medium` serves cost-sensitive ones, and `max` is warranted only when evals reveal measurable headroom at `xhigh`. Claude Opus 4.8 follows that guidance. Drop it to `medium` or `low` only after measuring that quality survives.

**Claude Opus 5.** All five levels are available. Demanding coding and agentic work moves up to `xhigh`, and `max` is for tasks that justify unconstrained token spending. Use `low` and `medium` freely to cut cost and response time wherever evals show that quality holds. Inherited settings need a fresh effort sweep.

**Claude Opus 5.5.** All five levels are available here too, but a request without `effort` runs a level lower than on Claude Opus 5 and earlier Opus models. Test several levels on your own tasks. Adaptive thinking can't be turned off, so effort is the primary control for reasoning and cost, and `thinking: {"type": "disabled"}` draws a 400 error at any level. At `xhigh` or `max`, set `max_tokens` high, because it caps thinking plus response text.